Knitters who buy patterns from a shop built with NextAuth.js v4 can't finish logging in with a Claude account, because the library expects RS256 and the token arrives signed another way. In Sign in with Claude, a beta service, Anthropic signs ID tokens with ES256 until the app is switched to RS256 in the Claude Console. NextAuth.js v4 can be told to accept ES256, so the shop needs no switch. The developer opens the provider definition used for Claude and, inside its `client` option, sets `id_token_signed_response_alg` to `ES256`:

```js
client: {
  id_token_signed_response_alg: "ES256"
}
```

This value controls what NextAuth.js v4 accepts. It has no effect on how Anthropic signs the tokens, which stays ES256 for this app.